`disableAllHooks`, `--bare`, and `--safe-mode` are among the Claude Code settings and flags that stop mods you installed, a mod being a plugin whose event handlers run inside Claude Code. They don't stop built-in mods, the ones that provide some of Claude Code's own features. Most built-in mods are turned off by disabling them in `/plugin`. One exception is `cc-plugin-sec-default`, which a user can't turn off.